**Q: I'm new to this. What does a good prompt look like for getting a clickable theory-of-change diagram from Claude?**

Here is one you can adapt in a Claude chat:

"I run a youth mentoring program. We pair high schoolers with adult mentors for weekly meetings over a year, and the goal is higher graduation rates. Show me our theory of change, and I want to be able to click the arrows between boxes to see what assumption each one is riding on. Where are the weak links?"

It says who is served, what the program does and what outcome it seeks. It then asks for clickable arrows and for the weak links, which points Claude at the assumptions connecting each step. Swap in your own program's details.